A recipe-planning assistant on Claude Haiku 5.5 catches a 400 about rejected reasoning, removes that one block in memory and retries. On the next turn it reloads the original history, and the error returns.

Haiku 5.5 has preserved thinking: the Claude API checks each `thinking` block against the conversation before it and accepts only a contiguous window of the original blocks. For a strip-and-retry, the developer strips from the rejected block onward, which removes a trailing run. If the history holds `role: "system"` messages, or two same-role messages in a row, he strips every thinking block instead.

He also persists the fact that the strip happened. Later requests then send the same stripped history, and the refused blocks don't return from storage.